**Article 11 of the WIPO copyright treaty and the GPL**

Laws that fulfil article 11 of the WIPO copyright treaty adopted on 20 December 1996, and similar laws, prohibit or restrict circumventing effective technological measures. A GPL-covered work is not to be deemed part of such a measure. Whoever conveys one, enabling others to make or receive copies, gives up the legal power to forbid circumvention insofar as it is done by exercising rights under the license. That is section 3, "Protecting Users' Legal Rights From Anti-Circumvention Law", of the GNU General Public License v3.0, listed for FFmpeg 7.0.2 in the third-party notices of Anthropic's anthropics/skills repository.